**Q: We ship with most of the risky features switched off by default. Surely the Claude Security plugin's Early Reachability Audit skips those code paths?**

A: It does not skip them. The audit, stage 2 of the plugin's attack-surface-analysis skill, fixes one rule throughout: a configuration-gated branch is takeable. The options that must be set to reach a path are recorded for that path, and a default is never grounds to prune, because the operator chooses the configuration and deployments in the field run all of them. One limit applies. The recorded option set must be simultaneously acceptable to the program. If a path requires options that the program rejects in combination, the path is classed as unproven and does not enter the inventory.